**Organizing the session you have open in Claude Code for VS Code**

The session in your active Claude tab can be given a new name, filed with related sessions, or flagged as unread, starting with v2.1.257 of the Claude Code VS Code extension. For a new name, run Rename Session Tab. To place the session in an existing session group or one you create, use Add Session Tab to Group. An unread mark in the sessions list comes from Mark Session as Unread.